**One cache breakpoint has served us fine so far. In what situations is it worth adding more to a Claude Messages API prompt?**

Three situations justify extra `cache_control` markers, up to the limit of 4. First, sections of the prompt may change at different rates, such as tools that rarely change next to context that updates daily, and separate breakpoints let those sections be cached independently. Second, you may want tighter control over exactly what gets cached. Third, a growing conversation can move your breakpoint 20 or more blocks past the last cache write, beyond the lookback window, and another breakpoint ensures a hit, provided an earlier request already wrote an entry near it. The markers themselves add no cost: Claude prompt caching charges for writes, reads and uncached input.